Two engineers at a camera-rental business each propose a fix for the same thing: a long lens-compatibility chart pasted into every prompt that their booking assistant sends to the Claude API. One wants to pay less each time the chart is resent. The other wants it removed. Their manager writes down both savings and totals them.

The first proposal is prompt caching, which re-bills stable, repeated input at the model's cache-read rate. The second is input hygiene, which removes or defers input. Both claim the same tokens, those of the chart, so their savings ceilings (the most each could save) are mutually exclusive. A deleted chart leaves nothing to cache, and the manager's total counts that spend twice. Each ceiling should be computed on its own, the two ranked, and the lower-ranked one reduced by its overlap with the higher.